# Choosing the next move for a working Claude Code plugin

A Claude Code plugin is a directory that Claude Code loads as one unit, named by a `plugin.json` manifest. Once a first version loads, the next step depends on what you need from it.

**The plugin needs to do more than provide skills.** Skills are only one kind of component. A plugin can also carry agents, hooks, MCP servers, LSP servers, and user configuration. Any mix is allowed, and no single component type is required, so add only what your use case calls for.

**You aren't sure it steers Claude as intended.** A plugin that loads without errors can still fail to change Claude's behavior. Write eval cases and run them from your shell with `claude plugin eval`. The command runs your cases with and without the plugin and scores the difference, which shows how reliably the plugin guides Claude.

**Other people should be able to get it.** Publishing has three parts: give the plugin a version, put it in a marketplace, and submit it for review.

**Your users work on claude.ai or in Cowork.** You don't need a second build, because the same plugin folder installs on both. Some components are Claude Code-only, however, and won't load there. The component support table lists which components load on each surface, so check it before you rely on a component for those users.

| Need | Action |
|---|---|
| More capability | Add agents, hooks, MCP servers, LSP servers, or user configuration |
| Evidence that it works | Run `claude plugin eval` |
| Distribution | Version, add to a marketplace, submit for review |
| claude.ai or Cowork users | Use the same folder and check component support |